On Alpine, if Claude Code's Search tool or `@file` mentions aren't locating files, the bundled search binary may not be running, and a system replacement is available. Alpine's community repository carries the `ripgrep` package, and the command that installs it is `apk add ripgrep`. With that done, Claude Code needs `USE_BUILTIN_RIPGREP` set to `0` to use the Alpine package.